User confirmation comes before any search of connected tools for a project or entity that Claude does not recognize. If someone sharing background for a document refers to an unknown project, Claude's instruction is to ask if a search should be done to learn more and to hold off until the user agrees. The requirement applies during the Context Gathering stage of doc-coauthoring, the skill at `skills/doc-coauthoring/SKILL.md` in Anthropic's anthropics/skills repository.